**Who does what: the division of work between Claude agents and Morgan Stanley staff**

Morgan Stanley uses Claude-powered agents in its finance function and in Morgan Stanley Fund Services, its back-office business for hedge funds. Anthropic's account, dated December 18, 2026, assigns distinct roles to agents and to people.

**The agent's part.** Consider the finance agent built with Claude Sonnet 4.6, which was in production at that date. It helps controllers, the finance staff who trace mismatched records, to investigate "breaks," meaning differences between those records. It draws on the controllers' expertise and suggests actions.

**The controller's part.** Those suggested actions go to controllers for review. The help with investigation is meant to leave them more time for analysis, judgment, and strategic decisions.

**The firm's part.** Across both businesses, Morgan Stanley professionals remain accountable for three things: oversight, controls, and outcomes. The firm was maintaining rigorous oversight as it built more controller expertise into agents across products, processes, and financial controls.

**How later agents are to be built.** Technology, testing, and monitoring are to be shared, which Anthropic's account said will let teams build on existing agents rather than start from scratch each time.

**The CFO's view.** Sharon Yeshaya, Morgan Stanley's Chief Financial Officer, listed stronger controls among the effects of the work with Anthropic, alongside faster problem solving and more time for judgment and insights. She said the firm had stopped talking about what AI might do and was seeing it work in production on some of the most time-consuming work in Finance.